**Will a long-running federated admin job die when its access token expires?**

*Python SDK. I was about to add a timer that rebuilds the client.*

Skip the timer. For a workload using an `org:admin` federation rule on Claude Platform, the Anthropic SDK and the `ant` CLI perform the Workload Identity Federation exchange for you. The client trades the workload's identity token for an access token on the first request. Before that access token expires, it reads the identity token again and repeats the exchange.

With the federation environment variables set, such as `ANTHROPIC_FEDERATION_RULE_ID` and `ANTHROPIC_IDENTITY_TOKEN_FILE`, construct the client with no arguments, exactly as for inference:

```python
client = anthropic.Anthropic()
```

The SDK also accepts these settings as explicit constructor arguments.